**Test plan: webhook receiver and cleanup job for Claude Managed Agents (PHP SDK, beta)**

Two components are under test. The receiver accepts webhooks from Managed Agents, and the cleanup job removes sessions and retires environments, the objects that sessions reference through `environmentID`.

**Receiver**

```php
use Anthropic\Core\Exceptions\WebhookException;

try {
    $event = $client->beta->webhooks->unwrap(file_get_contents('php://input'), getallheaders());
} catch (WebhookException $e) {
    http_response_code(400);
    exit;
}
```

1. Confirm that `ANTHROPIC_WEBHOOK_SIGNING_KEY` is set, since `unwrap` checks signatures against it.
2. Deliver a correctly signed request and expect a typed event in `$event`.
3. Deliver a request with a bad signature and expect the `catch` branch to run.
4. Check that the handler hands `unwrap` the raw body from `php://input` together with the request headers.

**Cleanup job**

```php
$environments = $client->beta->environments->list();
$env = $client->beta->environments->retrieve($environment->id);

$client->beta->environments->archive($environment->id);
$client->beta->sessions->delete($session->id);
$client->beta->environments->delete($environment->id);
```

5. Call `list()` and confirm that the test environment appears, then fetch it individually with `retrieve`.
6. Archive an environment that has an open session. The environment should become read-only while the session continues.
7. Verify that the job does not count on `delete` for an environment that a session still references, because deletion works only when no such reference exists. For that case the job should choose `archive`.
8. Remove a finished session with `$client->beta->sessions->delete($session->id)`, passing the session ID as the only argument.
9. Delete an environment that no session references and expect success.